A developer who wants to send progress updates from an MCP tool handler might try to pull a `{ notify }` helper out of the handler's second argument. Anthropic's `build-mcp-app` skill, in the `mcp-server-dev` plugin, says there is no such destructure. Progress notifications are sent by calling `extra.sendNotification` on the argument itself, with the method `notifications/progress`. The reason lies in the type of that `extra` argument, which is `RequestHandlerExtra`.